During his first week at an engineering consultancy, Omar hears that his mentor sent him a report-formatting workflow in Claude. He finds it, but it looks faded, and he can't tell how it differs from the other items on the page.

Omar is looking at **Customize > Skills**, where each user in a Claude organization sees their skills, the packaged workflows that Claude can use. The page has three sections:

- **Personal skills** are the ones he created or uploaded himself.
- **Shared with you** holds skills that colleagues shared directly with him. These appear grayed out until enabled.
- **Organization skills** are those an owner provisioned and those published to the organization. Users install these from the directory.

His mentor's skill sits under **Shared with you**, and the gray look means Omar hasn't enabled it yet.